# Memo to the budget owner: why usage numbers moved after adopting Claude Haiku 5.5

Our traffic is unchanged, yet the token counts reported by the Claude API differ from last month's, when we ran Claude Haiku 4.5. Here is what shifted and what we can adjust.

**Two causes push input tokens up.** One is the tokenizer, the component that splits text into tokens. Claude Haiku 5.5 uses the newer one found in Claude 4.7 and later models, and identical text comes out at approximately 30 percent more tokens, with the exact figure depending on the content. The other affects only multi-turn conversations: the model's thinking blocks from every earlier assistant turn stay in context and are counted as input. Our chat product therefore grew by more than the tokenizer accounts for. Engineering is recounting prompts and revising both `max_tokens` values and cost estimates.

**Caching now reaches our short prompts.** Our 1,500-token tagging prompt has always set `cache_control`, but Claude Haiku 4.5 required at least 4,096 tokens before caching anything. Claude Haiku 5.5 lowers that floor to 512 tokens, so the same request is cached with no edit on our side. Prompts under 512 tokens remain below the minimum.

**The control we plan to use.** Claude Haiku 5.5 accepts an optional `effort` parameter that trades response quality against speed and cost. Someone proposed turning thinking off everywhere with this setting:

```
thinking: {"type": "disabled"}
```

Claude Haiku 5.5 permits that when effort is `high` or lower. Adjusting `effort` is nevertheless the preferred way to make the trade, so we will tune it per workload first.